The `agent-identity` directory holds the key that a self-hosted Claude Managed Agents server signs agent tokens with. On Docker Compose, three steps hand it to the server:

1. If the archive has a `compose` directory, run `mv agent-identity compose/agent-identity`.
2. In `docker-compose.yml`, delete the `cma-server` service's `volumes: *server_mounts` line and uncomment the `volumes:` block below it. Repeat there any change you made to `x-server-mounts`, a list the service no longer reads.
3. From the directory holding `agent-identity`, run `sudo chown -R root:root agent-identity`, unless you use Docker Desktop on macOS or rootless Docker.